**Somebody edited where our Cowork telemetry gets exported. Is there a record of that, and what detail does it hold?**

Yes. The Claude Compliance API activity feed (`GET /v1/compliance/activities`) has the type `org_cowork_otlp_settings_updated`, returned as the `OrgCoworkOtlpSettingsUpdated` object. It records an update to the organization's Cowork OpenTelemetry monitoring export settings.

Four settings come as before-and-after pairs: `previous_otlp_endpoint` and `new_otlp_endpoint`, `previous_otlp_protocol` and `new_otlp_protocol`, `previous_otlp_resource_attributes` and `new_otlp_resource_attributes`, and `previous_otlp_content_capture` and `new_otlp_content_capture`. Export headers have no such pair; a single field, `otlp_headers_change`, tells whether they were set or cleared. All of these fields are optional, and some values are trimmed or withheld: endpoints keep only scheme, host and port, and header values are never included.